Claude's PubMed connector primarily accesses PubMed and PubMed Central, but it also reaches further into NCBI's resources. It can find related articles across NCBI databases, and it can discover related data in databases like Gene, Protein and Nucleotide when you ask Claude to find connections. Example prompts include "Find genes associated with this article" and "Show me protein sequences referenced in this paper".